Step 0 of the privilege-log-review skill, part of the litigation-legal plugin in Anthropic's claude-for-legal repository, comes before any log entry is reviewed. It tells Claude to research the forum's privilege-log requirements, meaning FRCP 26(b)(5)(A) or the state equivalent, together with any local rule variant and the judge's standing orders. From that research Claude is to identify the required fields, the level of description, and any category-log or metadata-log accommodations. The skill asks for primary sources to be cited for these findings.